Two weeks after onboarding, a general counsel's assistant finally gets Slack approved and linked. She does not want her boss to sit through all the setup questions again just to register it.

The ai-governance-legal plugin, from Anthropic's claude-for-legal repository, has a flag for this case:

```
/ai-governance-legal:cold-start-interview --check-integrations
```

It re-scans the connectors and refreshes the integrations table without repeating the full interview. That table dates from the original setup. After the interview's connector check, the cold-start-interview skill tells Claude to write a `## Who's using this` section and an `## Available integrations` section into the plugin config. It also has Claude merge the work-product-header logic, which decides the label placed on outputs for lawyers or non-lawyers, into the existing `## Outputs` section.